A chat interface with a panel for Claude's reasoning needs one extra setting after a move to Claude Opus 4.7 or Claude Opus 4.8. On these two models, thinking summarization is something the request has to opt back into, and the default is a silent one. The opt-in is `thinking.display: "summarized"`. Where reasoning is shown to users, `/claude-api migrate`, from the `claude-api` Agent Skill, writes that setting into the code.